Since he set Claude to pull order numbers from a distributor's website every morning, bike shop owner Kwame gets an email from Anthropic on many days and wonders if something is wrong.

These messages are routine notices for saved logins, Claude's beta feature for signing in to websites, rolling out gradually on Pro, Max, and Ultra plans in the US. Anthropic emails up to once a day when a scheduled task signs in, which explains his inbox, and about once a month for each device that uses a login. It also sends an email when:

- a passkey is set up for his logins
- a login is set to "Always allow," letting Claude sign in without asking
- a login is removed
- he selects "Start over" after losing his passkey, which deletes the logins it locked

Activity he doesn't recognize calls for logging out of all devices, removing the login, and changing the site's password.